**Q: What does `claude --effort ultracode` do on a model with no `xhigh` level, or when workflows are off?**

The Claude Code session still starts, but with ultracode off. Ultracode, the setting under which Claude orchestrates dynamic workflows for substantive tasks, is unavailable when workflows are turned off or the model doesn't support `xhigh` effort. In either case, the flag starts the session at the highest effort level that the model and any cap allow, up to `xhigh`.

On Opus 4.6, whose levels are `low`, `medium`, `high` and `max`, that means `high` unless a cap is lower, because `max` is above the `xhigh` ceiling. Passing `ultracode` to `--effort` requires Claude Code v2.1.203 or later.